Tom, a communications writer, asks Claude to save a finished draft into a team directory he has never attached, and the file does not land there. He has been copying drafts over by hand since. The limit comes from how Claude's file tools work in Chat and Cowork in Claude Desktop on Claude for Government.

Those tools do not write outside four places: the attached folders, the session's working folder, memory, and the folders listed in the **Allowed workspace folders** setting. The team directory is none of these.

Tom has to bring the destination within those bounds. It can be an attached folder, or an administrator can list it in **Allowed workspace folders** on the Config page. In Cowork, Claude can also ask to add another folder to the session, and by default the app prompts Tom when it does.